To spot-check the tests for a meeting-notes summarizer on the Claude API, a developer always reads the top ten rows of the file. All ten happen to be sales calls, while the file also holds standups and interviews.

Tier 2 of an eval case-set audit replaces that habit with a stratified sample, one drawn from each category. Draw twenty to fifty cases, stratified across `tags[0]` if it exists, otherwise uniformly at random, and read them closely.

```python
import random
from collections import defaultdict

groups = defaultdict(list)
for case in cases:
    groups[case["tags"][0]].append(case)

# three groups, ten each: 30 cases
sample = [c for g in groups.values() for c in random.sample(g, min(10, len(g)))]
```

Without tags, `random.sample(cases, 30)` does the job. Apply per-case checks to each sampled case, such as whether its success criteria are unambiguous and whether its reference answer passes the grader.